`ant`, the CLI, is the wrong tool for Claude in Amazon Bedrock on `bedrock-mantle`, the endpoint that serves the Messages API at `/anthropic/v1/messages`. The reason is request signing, which `ant` doesn't perform for that endpoint. Use cURL or the SDK there. The limitation is tied to the endpoint: `bedrock-runtime`, where the `InvokeModel` and `Converse` APIs live, can be called from the CLI.